Pairing on a radio station's playlist-notes generator, two Go engineers disagree. Both know that the station reaches Claude through Amazon Bedrock, yet each remembers a different function for connecting. Either could be right, because they have been thinking of different endpoints.

In the Anthropic Go SDK, the package `github.com/anthropics/anthropic-sdk-go/v2/bedrock` covers two Bedrock endpoints, and the endpoint determines the function. On `bedrock-runtime`, which is the route for the `InvokeModel` API, the choices are `bedrock.WithLoadDefaultConfig(ctx)` and `bedrock.WithConfig(cfg)`; the second takes a configuration value that the code supplies. On `bedrock-mantle`, the function is `bedrock.NewMantleClient`, and it streams over SSE (server-sent events).

The engineers settle the matter by checking which endpoint the station's setup targets. If it is `bedrock-mantle`, they call `bedrock.NewMantleClient`. If it is `bedrock-runtime`, they use one of the two `With...` functions.